**ClaudeLanguageModel**

`ClaudeLanguageModel` is the entry point of `ClaudeForFoundationModels`, Anthropic's beta Swift package for Apple's Foundation Models framework (OS 27 betas). You create it with a model name and a credential, pass it to `LanguageModelSession`, and use the session as with any Foundation Models provider.

```swift
import FoundationModels
import ClaudeForFoundationModels

let model = ClaudeLanguageModel(
  name: .sonnet5,
  auth: .apiKey(ProcessInfo.processInfo.environment["ANTHROPIC_API_KEY"] ?? "")
)

let session = LanguageModelSession(model: model)
let response = try await session.respond(to: "Plan a 4-day trip to Buenos Aires.")
print(response.content)
```

The `.apiKey` credential shown here is for simulator development. A bundled key can be extracted from a shipping app, so don't release with one.